A technical writer who occasionally contributes code likes to explain every step she writes. Her pull request to the Anthropic SDK for Ruby has a one-line note above an assignment that says what the assignment does, and a six-line explanation above an internal helper method. She wants to know whether reviewers will see this as thoroughness.

`REVIEW.md` in anthropics/anthropic-sdk-ruby tells reviewers to report two kinds of comment as Important: one that restates the code, and one that runs past three lines on a symbol that is not public. Her short note is the first kind, because it repeats what the line already says. Her long explanation is the second kind, because the helper is not public and six lines exceed three. She deletes the first comment and cuts the second to three lines or fewer.